# The Tree of Claims in html-plan

html-plan is a community plugin listed in the anthropics/claude-plugins-community repository on GitHub. Its output is an implementation plan delivered as one HTML page. The plugin's README sums up the aim in a single line: "Get a plan you can read in a minute and answer in place."

The page is organized as a tree of claims. A Title sits at the top, and three numbered levels lie beneath it. Every tier answers its own question and has its own way of being displayed.

| Level | Answers | Shown as |
|---|---|---|
| Title | What is this? | a short name, with your own words under "Why" |
| 1 | What can someone now do or see? | a UI mockup or a state machine |
| 2 | How does that work? | a call stack, a schema or a snippet |
| 3 | Where? | the code |

Read from top to bottom, the tiers move from identity to behavior, then to mechanism, and finally to location. The Title names the work briefly and keeps the user's own wording under the heading "Why". Level 1 describes the result as a person would meet it. Level 2 explains the workings behind that result, and level 3 shows the code itself.

The same tree does two jobs. While it is closed, it is the summary of the plan. A reader who wants more detail opens it one level at a time.